An interactive page that loads files from a CDN stops working when that CDN goes down. To avoid this failure, each playground has to ship as one HTML file, carrying its CSS and JavaScript inline and depending on nothing external. The rule covers every playground produced under the `playground` skill, which belongs to the playground plugin in Anthropic's claude-plugins-official repository.